A genealogy app asks Claude to trace a family name. The reply requests a lookup in the app's own records and also shows a web query, yet no web findings come with it. The developer suspects that the search failed silently.

Nothing failed. The records lookup is a client tool, one that the app's code runs, while `web_search` is a server tool. Claude can call both kinds in one group of parallel tool calls. The Claude Messages API then holds off on the server tool and returns `stop_reason: "tool_use"` so the app can run its client tools first.

The deferred call appears as a `server_tool_use` block, or an `mcp_tool_use` block, with no result block, and that absence is the only marker. Once the app returns its `tool_result`, the API runs the search. With programmatic tool calling, this response shape instead means that running code is paused.